# How to Port a Single-Agent App from the OpenAI Agents SDK to the Claude Agent SDK (Python)

**Step 1: Convert the tools.** Replace `@function_tool` with `@tool` and declare each schema explicitly. The Claude Agent SDK does not infer schemas from type hints, so the model sees what was written. Bundle the tools into an in-process MCP server with `create_sdk_mcp_server`, and pass it to the agent through `ClaudeSDKClient`.

**Step 2: Convert the agent.** `Agent` becomes a `ClaudeAgentOptions` object with a system prompt, called `expense_options` below.

**Step 3: Convert the guardrails and the runner.** `@input_guardrail` and `@output_guardrail` become plain checks before and after the loop, and `Runner.run` becomes `ClaudeSDKClient`.

```python
import re

def has_dollar_amount_check(msg):
    if re.search(r"\$\d", msg):
        return True, None
    return False, "I need a dollar amount to process this. Please include one (e.g., '$47')."

async def run(msg: str) -> str:
    allowed, rejection = has_dollar_amount_check(msg)
    if not allowed:
        return rejection
    async with ClaudeSDKClient(options=expense_options) as client:
        await client.query(msg)
        messages = [m async for m in client.receive_response()]
    return messages[-1].result or ""
```

An output check is another plain function, applied to `ResultMessage.result`. In both cases the application decides how a rejection is handled. To register the input check on the options instead, use the `UserPromptSubmit` hook.

**Step 4: Convert the sessions.** For in-memory multi-turn conversations, call `.query()` repeatedly on one open client. That history ends with the process. For a disk-backed conversation that survives restarts, resume by ID:

```python
from dataclasses import replace

async with ClaudeSDKClient(options=expense_options) as client:
    await client.query("Lunch with Acme, $47")
    turn1 = [m async for m in client.receive_response()]
session_id = turn1[-1].session_id

resume_opts = replace(expense_options, resume=session_id)
async with ClaudeSDKClient(options=resume_opts) as client:
    await client.query("What about $90?")
    turn2 = [m async for m in client.receive_response()]
```

The resumed transcript is stored locally and does not carry over to another machine.